An administrator can prompt members to bring their Claude for Government Web conversations and projects into Claude Desktop with an invitation on the app's home screen. Three conditions must hold for it to appear: Anthropic has enabled the import for the organization, the member runs Claude Desktop 2.9939.2 or later (earlier versions ignore the setting), and the setting, which starts off, has been turned on. Its name on the **Config** page is **Show the Claude for Government Web import banner**.